**Unfamiliar groups in the list**

While assigning roles for her bank's marketing division in Claude Enterprise, Sofia finds groups called "sandbox-testers" and "dummy-admins", plus groups from a company the bank recently bought. She suspects a sync error.

The list is working as designed. Her parent organization has connected multiple identity providers (single sign-on applications with directory sync), a beta feature for parent organizations enrolled in centralized management, on Enterprise plans and Claude Platform. Until group availability is available, every Enterprise child organization admin can see every synced group from every identity provider under the parent, including groups from a test identity provider.

As a child organization admin, Sofia can see which identity provider each synced group came from. She checks that origin before mapping a group to a role, which keeps her from picking a sandbox group by mistake.